**I thought the Masnet plugin for Claude was only a connector. Does it come with anything else?**

It comes with more than that. The Masnet plugin, built for Chile's public procurement, includes the Masnet MCP connector, which connects to mcp.masnet.com, and seven skills that teach each workflow:

- `masnet-acciones-y-propuestas`: doing things in Masnet on the person's behalf
- `masnet-bases-y-kim`: reading tender documents and asking KIM, Masnet's document assistant
- `masnet-configuracion`: proposing company configuration changes, only with an Administración (administration) connection
- `masnet-licitaciones`: searching, reviewing and evaluating Mercado Público tenders
- `masnet-mercado-y-precios`: analyzing prices and the market
- `masnet-ordenes-de-compra`: looking up purchase orders
- `masnet-primeros-pasos`: common rules and first steps of the connection